**I'm tired of approving every file edit in Claude Code and typing out long paths. Were shortcuts added for that, and how would I stop Claude if it ran ahead?**

Claude Code 0.2.47, released on April 2, 2025, addressed both annoyances. Pressing Tab auto-completed file and folder names, and pressing Shift + Tab toggled auto-accept for file edits. That version also added automatic conversation compaction, described as enabling infinite conversation length, which could be toggled with `/config`.

Stopping Claude got quicker in version 0.2.70 (April 17, 2025): pressing ESC once immediately interrupted Claude in Auto-accept mode.